A library catalog assistant has a helper, `is_allowed(url)`, that returns true or false for approved sites. Its developer needs to know how to turn a false into a blocked page load, and how Claude learns why.

In the browser toolset of the Anthropic Python SDK (beta), a URL policy signals its decision differently: it returns nothing to allow and raises `ToolError` to refuse. Wrap the helper and pass the wrapper as `url_policy`:

```python
from anthropic.tools import ToolError
from anthropic.tools.browser import BetaURLContext

def url_policy(context: BetaURLContext, url: str) -> None:
    if not is_allowed(url):
        raise ToolError(f"blocked: {url} is not on an allowed host")
```

After a refusal, `navigate` doesn't run and Claude reads the error's message, so that text is the explanation. The TypeScript SDK works the same way with `throw new ToolError(...)`, and there both `ToolError` and `BetaURLContext` are imported from `@anthropic-ai/sdk/helpers/beta/toolsets`.